`GetWeather` in the snippet below is a tool input type for the Anthropic Rust SDK (beta): a plain struct marked `#[derive(serde::Deserialize, schemars::JsonSchema)]`. It replaces a handwritten JSON schema for tool use with the Claude API. The `schemars` crate builds the schema from two inputs, the type itself and its doc comments, so the `///` line counts. When a tool call arrives, `parse_input()` returns its input as a `GetWeather`.

```rust
// cargo add anthropic schemars serde --features anthropic/schemars,serde/derive
#[derive(serde::Deserialize, schemars::JsonSchema)]
struct GetWeather {
    /// The city to look up
    city: String,
}
```